Channel memory in Claude Tag, which is Claude working in Slack, stores behavior changes that channel members make just by telling Claude, with no admin involved. Members can set output format ("remember for this channel: post reports as a table"), chattiness ("ask before posting anything longer than a screen"), thread behavior ("stay quiet in this thread unless someone tags you"), and scheduled work ("every morning at 9, post a digest of open threads"). To confirm that a change was saved, ask "what do you remember about this channel?" and correct anything that is wrong.